An ID such as `sesrsc_011CZkZBJq5dWxk9fVLNcPht`, with its `sesrsc_` prefix, is an example of a Managed Agents session resource ID in the Claude API. It turns up in the body `{"id": "sesrsc_011CZkZBJq5dWxk9fVLNcPht", "session_resource_id": "sesrsc_011CZkZBJq5dWxk9fVLNcPht", "type": "session_resource_deleted"}`, once under `session_resource_id` and once under the deprecated `id`. That body is a sample 200 response from `DELETE /v1/sessions/{session_id}/resources/{resource_id}`, the beta Delete Session Resource endpoint.